**I'm mixing async tools with server tools in the Claude Messages API, and a response has a `server_tool_use` block with no result anywhere. Is the response broken?**

It's a valid state: the call is unfinished. A response can have a `server_tool_use` or `mcp_tool_use` block with no result. You can detect this by taking the block's `id` and confirming that no later block in the response has it as `tool_use_id`. The API runs that call when you send the next request.

What you send depends on `stop_reason`. For `pause_turn`, send the response back with no `user` message after it. For `tool_use`, answer the `tool_use` blocks in one `user` message. For another value, such as `max_tokens`, leave the response out of `messages`.